**Catching a policy conflict before rollout**

Hana is preparing to deploy Claude Desktop on third-party (3P) to a university's Windows staff machines. She knows the domain restricts which accounts can run as services and wants to learn about a conflict before the tickets arrive.

The readiness check answers this. Claude's virtual machine runs under an account in the `NT VIRTUAL MACHINE\Virtual Machines` group (SID `S-1-5-83-0`), which needs the **Log on as a service** right. Hana runs the readiness check as an administrator on a device that has Virtual Machine Platform enabled. Before rollout, it should be a device that her policy applies to; later, an affected device works too.

She reads the **VM service logon right** line. When the group lacks the right, or is denied it, the line shows one of these:

```
SeServiceLogonRight not granted to S-1-5-83-0
SeDenyServiceLogonRight is set for S-1-5-83-0
```

In either case, the virtual machine can't start until the policy changes.